**Q: I've got a messy spreadsheet. Some rows have just a LinkedIn link, others an email, others a name and employer. Can Lusha in Claude get me phone numbers from that kind of mix?**

All three starting points are supported. The email finder and phone lookup in the Lusha plugin for Claude accepts a name and company, an email address, or a LinkedIn URL. From any of these it looks up emails, direct dials and mobile numbers. A row with only a LinkedIn link is therefore a valid input, and so is a row with only an email. Revealing a contact uses Lusha credits, and Lusha shows the cost before you spend one.